`notifications/claude/channel` is the notification method that a Claude Code channel server uses to push an event into the session. In TypeScript, where `mcp` is the MCP SDK `Server` instance and `body` is the text to deliver:

```ts
await mcp.notification({
  method: 'notifications/claude/channel',
  params: {
    content: body,
    meta: { path: '/', method: 'POST' },
  },
})
```

`content` becomes the body of the `<channel>` tag that Claude sees, and each `meta` key becomes an attribute, as in `<channel path="/" method="POST">`. Channels are in research preview, and Team and Enterprise organizations must explicitly enable them.